A crossword publisher generates draft clues with Claude and wants its jobs to pause whenever the Claude API answers "too many requests," which is HTTP 429. Its tools span several languages, and each SDK has a handler for that status:

| SDK | Handler for 429 |
| --- | --- |
| Java, PHP | `RateLimitException` |
| Ruby | `RateLimitError` |
| Go | `apierr.StatusCode == http.StatusTooManyRequests` |
| Rust | `CallError::Api(error) if error.kind() == ApiErrorKind::RateLimit` |

In Go, `apierr` is a `*anthropic.Error` filled by `errors.As()`.

Reaching the monthly spend cap also returns a 429, and that one keeps failing until access resumes. The Messages API marks it with an error code that has a narrower class: `EnforcedSpendLimitReachedException` in Java and PHP, and `EnforcedSpendLimitReachedError` in Ruby. The rate-limit class catches it too, so the spend-limit handler must come first. Claude Managed Agents doesn't add the code, so retries after any 429 need a limit.